SEP-2484, a Model Context Protocol (MCP) proposal created 2026-03-27, keeps its traceability file (`sep-NNNN.yaml`, which maps a SEP's normative requirements to conformance checks or exclusions) as structured data. The proposal gives two benefits of this form. Tooling can link a failing conformance check back to the specification section it tests, and the conformance CLI can report coverage separately for each SEP.